Running a connection to Harness locally over stdio, meaning standard input and output, is supported, and packaging that same connection as a Node-based MCPB extension is also possible. Both options belong to the Harness MCP Server, the plugin in the Claude marketplace that gives MCP-compatible clients access to Harness platform workflows.